**Adding an install to an existing MCP tunnel**

A second install of a Claude Enterprise MCP tunnel does not need a new tunnel. The Owner goes to the existing tunnel's page in claude.ai and creates a fresh credential named after the new install. A tunnel client connecting with that credential can be handed any of the tunnel's requests. It appears only one time, its lifetime is set under **Expires in**, and its expiry date should be written down. This credential is the connect token, listed under **Connect tokens**.